**Why Admin Console retention can start deleting idle Claude Desktop sessions after an update**

Idle sessions may be permanently deleted on a Claude Desktop device whose Enterprise Admin Console configuration had been set aside and then applies again with its retention periods. One cause is a device profile made up only of expired settings. Such a profile once locked local settings and displaced a served configuration; it now does nothing. The reason is a change in v4.16336.0, dated 2026-11-03, which stopped treating a setting past its deprecation date as a configuration error and began ignoring it, as with `organizationPluginsUrl`.